A `record`, `class` or `struct` definition gives a C# program a helper type, and in a top-level-statement file it has one valid position: after the last top-level statement, at the end. A program that calls the Claude API through the Anthropic C# SDK will not compile if, say, a record appears above `var client = new AnthropicClient()`. The compiler reports CS8803 (top-level statements must precede type declarations).

```csharp
using System;
using Anthropic;

var client = new AnthropicClient();
Console.WriteLine(new Note("client ready"));

record Note(string Text);
```